**`fireReason` (TypeScript Agent SDK v0.3.280 or later)**

`fireReason` is an optional string on a `task-notification` origin that says why a `scheduled-trigger` notification, meaning a scheduled prompt delivered into a Claude Code session, fired. Its value is a short lowercase token such as `scheduled`, `manual`, `retry`, `catch_up` or `api`. Anthropic servers set it on the deliveries of a cloud scheduled task, and your application sets it when declaring a scheduled run of its own. If neither sent one, the field is absent. It requires TypeScript Agent SDK v0.3.280 or later.

```typescript
origin: { kind: "task-notification", subkind: "scheduled-trigger", fireReason: "scheduled" }
```